Higher accuracy can be bought with added latency by giving each AI call an easier, more focused job. That trade works when a task breaks cleanly into fixed subtasks. Two more conditions apply: the team understands how available and performant each agent in the pipeline is, and the overall task can tolerate a failure or delay in one agent. Under these conditions, Anthropic's "Building Effective AI Agents" guide recommends a sequential workflow.